A paid latency lever on the Claude API, such as fast mode or hedged requests, is a change that can cut a wait while adding cost. Evaluating one takes two numbers placed side by side: what a task costs today and what the lever would add. The added amount comes from the lever's current documentation page. Together the figures show whether the lever fits the cost limit, which is set on total cost per task.